A gateway that accepts MCP event webhooks only from known servers cannot rely on HMAC, since the server and the endpoint share the secret and the signature says nothing about which server sent the message. The gateway also cannot take a verification key from the delivery, because that reduces its allowlist to trust-on-first-use; the key must come from an origin that the client already authenticates. The Events Extension (SEP-3415, created 2026-10-05, Final) meets this need with asymmetric signing, left optional to avoid imposing key management on simple and serverless servers.